**Early feedback before marking a pull request ready**

An author who wants Claude to check work in progress does not have to take a GitHub pull request out of draft first. Drafts receive no automatic review, but a requested one does run. Posting `@claude review` at the start of a new top-level comment asks Claude Code Review to review the draft, provided the pull request is open and the commenter has write, maintain, or admin permission.